Every holiday, Denise, a school secretary, recalculates her grandfather's rice dish on scrap paper for four, nine or twenty guests, and her nieces keep asking where the dish came from and what the original card looked like.

Claude can answer all three needs with one interactive HTML artifact, a web-style page that Claude builds during the chat. Denise uploads a photo of the card and asks for an interactive recipe artifact with three parts: a serving size adjuster that automatically recalculates ingredient quantities, a small "Explore the Tradition" box with cultural context about the dish, and the original handwritten recipe displayed at the end in a museum-quality frame. Whether and how she can share the finished artifact with her nieces depends on her Claude plan.